The Files panel reached remote and SSH Code sessions in Claude Desktop v1.12603.1, released on 2026-06-11. With the panel, a user working in one of those sessions could search the session's files and open any of them in the viewer. The same release also placed a Show in Files button in the file viewer.